**Is there anything in the Claude marketplace for someone wiring GoCardless payments into an app? I'm new to this and don't know where to start.**

Yes. The Claude marketplace on claude.com lists a plugin called GoCardless, and its stated purpose is to "Build GoCardless payment API integrations." An integration here means the code that connects your application to the GoCardless payment API. The listing says the plugin gives "intelligent, context-aware guidance" for building those integrations directly from Claude, so the guidance arrives inside Claude while you work on the integration. The plugin's marketplace page has an "Add to Claude" link for adding it.